A QA tester at a record label uploads two locked-down files to Claude: an encrypted ZIP of track notes and an encrypted PDF that opens without asking for anything. Both pass, although the screening server refuses files whose tags can't be read.

Both results are expected. With Inference hooks file checks (beta, Claude Enterprise only), the AI security server reads `sensitivity_labels.type` in each file frame, and denying `unreadable` does not catch every encrypted file. A PDF that opens with no password normally gives `found`, so the rule's `label_id` comparison against blocked Microsoft Purview GUIDs decides it. An encrypted ZIP normally gives `not_applicable`, where labels reveal nothing and the server decides from the frame's other fields, plus content if **Send file content** is on. To stop those two files, the developer has to change the `found` and `not_applicable` branches.